Describing what a tool for Claude expects as input is done with a Ruby class in the Anthropic Ruby SDK. Each field gets one line made of `required`, the field name and its type. A temperature tool might need a number plus a unit that can only be one of two values; the number is a `Float`, and the unit's fixed choices go in `Anthropic::InputSchema::EnumOf`. The class that holds these lines inherits from `Anthropic::BaseModel`:

```ruby
class TemperatureInput < Anthropic::BaseModel
  required :degrees, Float
  required :unit, Anthropic::InputSchema::EnumOf[:celsius, :fahrenheit]
end
```